An export button is nearly finished at a company that makes crew-scheduling software for airlines. It takes a review item tagged with one airline's ID and writes out every message listed in it, on the assumption that they all belong to that airline.

That assumption is unsafe. The company offers Enterprise Frontier Safeguards (EFS) on the Claude API, and the item is a Safety Case. Even when a Safety Case names a single customer's user profile, messages from other customers can appear in it. The export therefore needs a filtering step before the airline sees anything: keep only the messages the company sent with that airline's user profile, and drop the rest. To learn which customer a message belongs to, the code looks up its message ID in the company's own log of message IDs.